**Why a cloud session may ask before reading an artifact**

An approval request can appear when Claude Code's Artifact tool is about to read an artifact (an interactive page on claude.ai) in a cloud session, on top of whatever your permission mode and rules already prompt for. Who answers it varies: the classifier may approve in auto mode, while in a Cowork session only you can. One cause of this request is a cloud session that lacks network access, which for a cloud environment is the **None** level.